**Item fields in the List Agent Versions (Amazon Bedrock) example response**

List Agent Versions, a beta Managed Agents endpoint of the Claude API on Amazon Bedrock, returns an agent's versions in a `data` array. In its example 200 response, an item has nine fields: `id`, `archived_at`, `created_at`, `model`, `name`, `resource_arn`, `type`, `updated_at` and `version`. There, `type` is `"agent"` and `version` is the number 1.

```json
{
  "id": "agent_011CZkYpogX7uDKUyvBTophP",
  "archived_at": null,
  "created_at": "2026-03-15T10:00:00Z",
  "model": {
    "id": "us.anthropic.claude-sonnet-5-5"
  },
  "name": "My First Agent",
  "resource_arn": null,
  "type": "agent",
  "updated_at": "2026-03-15T10:00:00Z",
  "version": 1
}
```